Researchers who need to correct batch effects in single-cell RNA-seq data, or to integrate several such datasets, have two models to choose from in Anthropic's bio-research plugin. One is unsupervised and is called scVI. The other, scANVI, is semi-supervised and draws on cell type labels. Workflows for both sit in one reference file, `scrna_integration.md`, which belongs to the plugin's scvi-tools skill in the `anthropics/knowledge-work-plugins` repository on GitHub.